**A model trusted with financial approval**

Financial approval was one of the tasks singled out when a software executive explained which AI model his company trusts with sensitive work. "It's one of the few models we trust to handle sensitive, enterprise-grade actions safely—especially with financial approval and working with our Workato Enterprise MCP servers," he said, after praising the model for keeping context across complex workflows. The speaker was Adam Seligman, CTO of Workato, and the model was Claude, with no version named. Performance and trust drove Workato's choice.